Code review on a concert-ticketing agent raises a worry: the agent just gained web search, and sometimes a search is requested but has not yet run when the seat-map function is called. A reviewer asks for a special branch. None is needed on the Claude API if the loop treats every `tool_use` response alike: it returns the assistant content unchanged, a user message of only `tool_result` blocks, and the same `tools`. The API then runs the waiting server tool itself. In Python, with `run` as the agent's dispatcher:

```python
while response.stop_reason == "tool_use":
    results = [
        {"type": "tool_result", "tool_use_id": b.id, "content": run(b.name, b.input)}
        for b in response.content if b.type == "tool_use"
    ]
    messages.append({"role": "assistant", "content": response.content})
    messages.append({"role": "user", "content": results})
    response = client.messages.create(
        model="claude-opus-5-6", max_tokens=1024, messages=messages, tools=tools
    )
```

A returned `container` needs its ID sent back, and a waiting `mcp_tool_use` block needs the same `mcp_servers`. Resumable Messages (beta) has its own steps.